Twice this week, Ben corrected Claude Code about how his team runs tests. Each time he meant to add the rule to CLAUDE.md, the project's instruction file, and each time he moved on and forgot. His sticky note of "things to write down" keeps growing.

A `Stop` hook can take over the reminding. In Claude Code, a `Stop` hook receives the path to the session transcript when Claude finishes responding. Ben can have the hook run a script that opens the transcript at that path, reviews what happened in the session, and proposes updates to CLAUDE.md.

Timing is the advantage, because the suggestion arrives while the gap that the session exposed is still fresh. When Ben accepts a proposal, he can send the edit through a pull request, where it is reviewed like any other documentation change.